Claude Opus 4.6 and Claude Opus 4.5 are the two Opus models with token counting support on Amazon Bedrock (bedrock-runtime). Token counting estimates how many input tokens a Messages API request contains before it is sent. On this platform the count is obtained through Amazon Bedrock's `CountTokens` API. No other Opus version is on the bedrock-runtime list, whose remaining entries are Claude Sonnet 4.6 and Claude Haiku 4.5.